**Run your own tasks to pick an effort level (Python, Claude Opus 5.6)**

Results on real workloads should decide how much Claude Opus 5.6 thinks, not arithmetic on an old budget. Take this Python SDK call:

```python
client.messages.create(
    model="claude-opus-4-6",
    max_tokens=16000,
    thinking={"type": "enabled", "budget_tokens": 10000},
    messages=[{"role": "user", "content": "..."}],
)
```

To migrate it, put `model="claude-opus-5-6"` and `thinking={"type": "adaptive"}` in place of the old values, then add `output_config={"effort": "medium"}`. From that baseline, rerun the tasks at `low`, `high`, `xhigh` and `max` and compare, leaving `budget_tokens` unconverted.